An administrator who manages her company's Claude API access is asked to turn on, for everyone at once, the behavior in which Opus 4.8 answers whatever Claude Fable 5 declines. She looks for an organization-wide toggle and finds nothing.

No such toggle exists. Fallback from Claude Fable 5 to Opus 4.8 has no account-level switch and no session-level switch: each API call must include the fallback configuration. A call that leaves it out returns a refusal and is not silently retried on the fallback model.

The work therefore belongs to the developers, who have two routes. Server-side fallback uses the `fallbacks` parameter on each request and is available on the native Claude API and Claude Platform on AWS. Elsewhere, including Amazon Bedrock, Vertex AI, Microsoft Foundry and the Message Batches API, they use client-side fallback with the refusal-fallback middleware in the Python, TypeScript, Go, Java and C# SDKs.